Developers who want one course that runs from API basics through prompt evaluation, prompt engineering, tool use, Retrieval Augmented Generation, Claude's features, the Model Context Protocol and agents can find that sequence at academy.claude.com. Each of those eight subjects is its own module, and a short introduction with an overview of Claude models comes before them. The Claude Academy course is titled "Claude with Amazon Bedrock".